**Adding context that depends on several tool calls together**

Some context makes sense only for a combination of calls, such as Claude reading two files from the same module in parallel. In Claude Code, `PostToolUse` is a poor fit for this, because it is triggered separately for each tool and those runs happen concurrently for parallel calls. A hook that needs the whole set at once, in one invocation, belongs on `PostToolBatch`.